Attestation data from claude.ai Security posture, read through the Compliance API, describes identifiable people. An attestation is a person's recorded statement about a security control, and the data exposes user IDs, email addresses, IP addresses and user agents of those who make them. These values are personal data. A copy in your own systems remains after the person's membership in the organization ends, so inform the people who attest before you start collecting.